**Q: Where does my API key go when I request a Claude Tag Bundle Domain? I was about to tack it onto the URL.**

Put it in a header. Anthropic's example request for Get Bundle Domain, the Claude API's beta endpoint that returns one network rule of a Claude Tag Bundle, passes the key as a bearer token in the `Authorization` header:

```bash
curl https://api.anthropic.com/v1/organizations/claude_tag/bundles/$BUNDLE_ID/domains/$DOMAIN_ID \
    -H 'anthropic-version: 2026-10-21' \
    -H 'anthropic-beta: experimental-claude-tag-2026-10-21' \
    -H "Authorization: Bearer $ANTHROPIC_API_KEY"
```

The word `Bearer` comes first, then a space, then the key. That header is in double quotes so that the shell expands `$ANTHROPIC_API_KEY`.